**What do the bracketed labels after the citations in a subpoena-triage memo mean? I have limited time and want to know which cites to check first.**

Those labels are source tags. In a memo from the subpoena-triage skill in Anthropic's claude-for-legal repository, each citation carries a tag that shows where it came from, for example `[Westlaw]` or `[web search — verify]`. The memo template says that `verify` tags carry higher fabrication risk and should be checked first, so start with those. The tags set an order of work and do not excuse any citation from review: the same template describes every citation in the memo as AI-generated and unverified.